**Q: I'm new to Forge and keep needing to look things up. Can the Atlassian Forge Skills plugin pull reference material, and if so, from where?**

Yes. The listing for Atlassian Forge Skills in the Claude marketplace names two bodies of reference material that the plugin can look up: the Forge docs and the Atlassian Design System. Those lookups run via MCP. The plugin is a bundle of Forge-focused skills plus Forge MCP configuration, so documentation and design system lookups come in the same package as its skills for building Atlassian Forge apps.